"Why does my script show so few jobs?" asks a developer at a craft brewery that generates tasting notes with message batches on the Claude API. Her Go script makes one list call, prints what comes back and exits, so batches beyond the first page of results never appear.

`ListAutoPaging` in the Anthropic Go SDK solves this. It returns an iterator that requests more pages on its own, so one loop visits every batch. `iter.Next()` advances the iterator, and `iter.Current()` returns the batch it points at.

```go
iter := client.Messages.Batches.ListAutoPaging(context.TODO(), anthropic.MessageBatchListParams{
	Limit: anthropic.Int(20),
})
for iter.Next() {
	fmt.Println(iter.Current().ID)
}
if err := iter.Err(); err != nil {
	panic(err.Error())
}
```

The `iter.Err()` check belongs after the loop. It is where the script learns whether the iteration hit an error, so leaving it out hides failures.